**Q: Claude Code just gave me "Command failed with ENOENT" and something about an executable not being found. What broke?**

Claude Code tried to run a program and couldn't locate it. The message reads `Command failed with ENOENT: <command>` together with `Executable not found in $PATH`, where `PATH` is the list of folders searched for programs.

The fix has two steps. First, make the program findable: install it if it's missing, or add its folder to your `PATH` if it's already installed somewhere else. Second, start Claude Code again, and launch it from a shell that finds the program. Don't skip the second step, because restarting from such a shell is part of the fix.